**My release tags all start with a v. Will the MCP Registry reject `v1.0`?**

It won't. The MCP Registry, currently in preview, treats `v1.0` as a prefixed version, and prefixed versions are allowed in the `version` field of `server.json`. They are not among the recommended formats, though; that status goes to semantic versions like `1.0.0`, semantic prereleases like `1.0.0-beta.1` and semantic dates like `2025.11.25`. Be careful about mixing styles: if your server already uses semantic versions, publishing one that does not conform makes it "latest" even when it would otherwise sort earlier.